Surf conditions change daily, so a surf school's booking app uploads a fresh forecast each dawn for Claude to consult. Instructors want a label showing when today's forecast stops being usable. The Files API provides both pieces. With the Anthropic PHP SDK (0.43.0 or later, no beta header), `expiresInSeconds: 86400` gives the file one day from upload, and the returned object's `expiresAt` holds the resulting time:

```php
use Anthropic\Core\FileParam;

$temporary = $client->files->upload(
    file: FileParam::fromString($content, 'forecast.txt', contentType: 'text/plain'),
    expiresInSeconds: 86400,
);
echo $temporary->expiresAt?->format(DATE_ATOM), "\n";
```

The nullsafe `?->` operator lets the same line run for files uploaded without an expiry, such as the school's beach guide, where `expiresAt` is `null`. The expiry can't be altered afterwards, and a message that references the forecast past that time fails. Expiry doesn't promise that the data is deleted.